`"thinking_delta"` is the `event.delta.type` of a `content_block_delta` event that carries thinking content in a Claude API stream, and the Anthropic Python SDK puts its text in `event.delta.thinking`. The block itself opens earlier, with a `content_block_start` event whose `event.content_block.type` is `"thinking"`. The example opts in to `"display": "summarized"`, without which thinking text is empty on Claude Opus 5.6.

```python
with client.messages.stream(
    model="claude-opus-5-6",
    max_tokens=64000,
    thinking={"type": "adaptive", "display": "summarized"},
    messages=[{"role": "user", "content": "Analyze this problem"}]
) as stream:
    for event in stream:
        if event.type == "content_block_delta" and event.delta.type == "thinking_delta":
            print(event.delta.thinking, end="", flush=True)
```